Extended thinking is the manual thinking mode of earlier Claude models, in which a request sets `thinking.type` to "enabled" and supplies `budget_tokens`. It is deprecated on Claude Opus 4.6 and Claude Sonnet 4.6. Later models, including Claude Opus 5.6 and Claude Sonnet 5.6, do not accept it. Those two models use adaptive thinking, where the model decides how much to think, steered by effort.